**Q: We have Okta Cross App Access. Does Claude Desktop do anything with it for MCP servers?**

Yes. Cross App Access is Okta's name for MCP's Enterprise-Managed Authorization, and Claude Desktop 20.10192.0 or later uses it through the **Auto-connect with your identity provider** switch (`oauth.enterpriseManaged`) on a managed MCP server set to **Bring your own client**. Turn it on only if your identity provider and the server's authorization server both support Enterprise-Managed Authorization.

Claude Desktop asks your identity provider for a signed statement of who the user is. It then trades that statement for an access token at the server's authorization server, so the user is connected without a click. Every access token requires a new statement from the identity provider.